**Three silent endings to an approval attempt**

Closing the approval tab, opening an expired `request_uri` and reusing a spent one all look identical to an app that links customers through Claude Platform OAuth (beta). None of them triggers a callback, so there is no `error` value to inspect. When someone is back in the product and linking never reported a result, skip the diagnosis, because the cause can't be determined. Start the linked billing approval over, using a fresh pushed authorization request. This situation is known as the no redirect case.